**Q: Nearly everything passes in our test-based eval of code written by Claude. How can I tell whether the tests are just too easy?**

Try to fool them yourself. Write an answer that is deliberately wrong but plausible, such as a function that handles the ordinary input and botches an edge case, then run it through the grader and confirm it fails. If it passes, the grader is too lenient: the tests aren't thorough enough to catch wrong answers, and they need strengthening before the pass rate means much. A test-based grader catches only what its tests cover, so this check belongs ahead of the first full paid run.